**One SDK client for everything, pointed at self-hosted Claude Managed Agents: why the 404s?**

*Agent and session calls succeed. Our summarizer, which uses the Messages API, gets 404. So does a nightly Dreams job. Routing bug?*

Both responses are expected, and they have different fixes.

A self-hosted Claude Managed Agents server doesn't serve the Messages API or other APIs outside Managed Agents, so those requests return a `404` error. Create a second SDK client that calls the Claude API or your inference provider, and send the summarizer's requests through it. The first client stays pointed at your server for Managed Agents calls.

Dreams requests also return a `404` error, because Dreams isn't available on a self-hosted server. Remove the nightly job's Dreams calls from your client.